**Typo in my env var credential: the `secret_name` is wrong. Quick update call to rename it?**

An update can't change it. `secret_name` is one of four structural fields on a Claude Managed Agents (beta) vault credential that are locked once the credential is created. The full set is `mcp_server_url`, `secret_name`, `token_endpoint` and `client_id`. Changing any of them means archiving the credential and creating a new one with the right value.

Archive the mistaken credential with `POST /v1/vaults/{id}/credentials/{cred_id}/archive`. That purges the secret payload, so have the secret ready to supply again when you create the replacement. The fields that stay editable are the secret values, `display_name` and, on environment variable credentials, `injection_location`.